**Decision guide: should your code retry a Claude refusal on another model?**

When a Claude model declines a request, an application can resend it to a second model from its own code. These questions settle whether that manual retry is the right tool.

*Do you need to write it at all?* Write the retry when you want custom logic, or when server-side fallback is unavailable for your model. Claude Haiku 5.5 is an example of a model that lacks it.

*Does the refused request use Resumable Messages?* If that feature is turned on in the request, skip the plain loop over models. Refusals and fallback with Resumable Messages has its own procedure, and that one applies.

*Is your model covered?* The pattern is supported for these model IDs:

- Fable: `claude-fable-5-2`, `claude-fable-5-1`, `claude-fable-5`
- Mythos: `claude-mythos-5-2`, `claude-mythos-5-1`, `claude-mythos-5`
- Opus: `claude-opus-5-6`, `claude-opus-5-5`, `claude-opus-5`
- Sonnet: `claude-sonnet-5-6`, `claude-sonnet-5-5`
- Haiku: `claude-haiku-5-5`

*Is your platform covered?* It is stable on the Claude API, Amazon Bedrock, Amazon Bedrock's bedrock-runtime, Claude Platform on AWS, Microsoft Foundry, and Claude Models on Google Cloud in both the Anthropic managed and Google managed forms.

*Have you accounted for the cache cost?* The second model's prompt cache starts cold, so the retry writes the prompt into it. Some models return a token for fallback credit, and on those models redeeming the credit avoids that cost.